"Payment reminder sent to ACME Corp" is the confirmation that ends a fictional walkthrough of one-click actions in Anthropic's email-agent demo. Before that message, the user clicked a button whose label described the operation: "Send payment reminder to ACME Corp for Invoice #2024-001". The agent had produced the button as an action instance, meaning an action template given specific parameters, after searching the user's emails and discovering an invoice 15 days overdue. The walkthrough belongs to the action-creator skill in anthropics/claude-agent-sdk-demos, and the demo it describes is not intended for production.